Kwame, a site reliability engineer, changes models in Claude Code on a sluggish workstation. After a short pause, he sees a notice ending in `couldn't confirm it was saved as your default (~/.claude/settings.json is still being written)`. He can't tell whether his choice will last beyond this session.

This ending doesn't report a failed write. Claude Code saves a model picked as the default to the user settings file, `~/.claude/settings.json`, and the notice means that the write hadn't finished after three seconds. It continues in the background, so the default may still end up saved.

Kwame has two ways to settle the question. He can check which model his next session starts on, or he can run `/model <name>` again with the model he wants.